**I run the self-hosted Agent Proxy in Kubernetes. The upgrade steps I've seen use `sudo` and `systemctl`. Do those apply to my pods?**

Those commands are the procedure for a proxy on a VM. In Kubernetes, you update the self-hosted Agent Proxy by rolling out a new proxy image that contains the new Claude Code, and then you wait for the rollout.

The image's Claude Code is what counts, because each Claude Code version pins one proxy version. The general ordering rules still hold: update every copy of the proxy before you update its runners, and if your secrets file has an `identity:` entry, limit its cloud access before you start.